The session budget cap reaches a script as an error. In a Claude Managed Agents (beta) session with async tools, new calls don't run once the cap is hit, and the first new call that a script makes there returns an error to it. A script that makes a further call after this error is ended by the server. The ending isn't immediate if calls are still open: the server waits until the script's open calls have results.